`"end_turn"` is the `stop_reason` value that marks a normal completion in the Messages API. It is new to code being ported from Text Completions (`client.completions.create()`, removed in the `anthropic` Python SDK 1.x) to `client.messages.create()`. The two values that such code already knows, `"stop_sequence"` and `"max_tokens"`, carry over with the same spelling.

| `stop_reason` | Status after the port |
|---|---|
| `"stop_sequence"` | carries over |
| `"max_tokens"` | carries over |
| `"end_turn"` | new, normal completion |